**Batching Managed Agents work**

*Can I run Managed Agents through batches to get the 50 percent discount?*

No. Batch processing isn't available for Managed Agents. The Message Batches API is built around Messages API requests: you submit a set of them to `/v1/messages/batches`, each one is handled independently and asynchronously, and you retrieve results once processing has ended for all of them.

The 50 percent batch discount therefore applies to work that you submit as Messages requests in a batch. If part of your workload can be written that way, such as summarizing a dataset, moderating user content or running test cases, you can send that part through the Message Batches API with any Claude model.